A QA analyst named Hanna is writing a mock server and needs realistic values for a freshly created resource. Her draft omits every field that the request did not send, and she is unsure whether that matches real behavior.

She is mocking the Claude API's beta Create Environment endpoint, `POST /v1/environments`. In Anthropic's example, the request sends only `name`, `config` and `description`, yet the 200 response includes these values:

```json
{
  "archived_at": null,
  "created_at": "2026-03-15T10:00:00Z",
  "updated_at": "2026-03-15T10:00:00Z",
  "metadata": {},
  "scope": "organization"
}
```

That excerpt shows a new environment that is not archived, has identical creation and update timestamps, and carries an empty `metadata` object although none was supplied. `scope` controls visibility, and `"organization"` means visible to all accounts. When a request leaves `scope` out, the default depends on the organization type. API organizations support only `"organization"`, and `"account"` is rejected for them.